A session budget in Claude Managed Agents (beta) is one spending cap that all threads of a session share. Its amount is expressed in cents, so "500" means $5. Each thread's cost is priced at the model that served that thread. When the cap is reached, the threads pause independently of each other.